**When a Claude API call throws in TypeScript, how do I work out what kind of failure it was? Right now I eyeball the wording and `switch` on it.**

Drop the wording check: never classify errors by matching the text of their messages. The SDK throws typed exception classes, so wrap the call in `try`/`catch` and test with `instanceof`. The classes hang off the default import.

```typescript
import Anthropic from "@anthropic-ai/sdk";

const client = new Anthropic();

try {
  await client.messages.create({
    model: "claude-opus-5-6",
    max_tokens: 16000,
    messages: [{ role: "user", content: "Summarize today's tickets." }],
  });
} catch (error) {
  if (error instanceof Anthropic.AuthenticationError) {
    console.error("Invalid API key");
  } else if (error instanceof Anthropic.APIError) {
    console.error(`API error ${error.status}:`, error.message);
  }
}
```

Put the specific classes first and the general `Anthropic.APIError` last. Logging `error.message` is fine; branching on it is not.